The MCP connector brings two separate hazards into a migration from Claude Sonnet 5.5 to Claude Sonnet 5.6. The first is naming: certain server names that the older model accepts produce a 400 error on the newer one. The second involves tool lists. When a thinking block is sent back, the API checks that the system prompt, tools, and messages before it are unchanged. A change in an MCP server's tool list can fail that check, and Claude Sonnet 5.6 then returns the "bound to a different conversation" 400 error by default.